**`prompt-audit` as the noise filter for Claude model comparisons**

`prompt-audit` is the procedure for reviewing a Claude app's existing prompt for dated content before a cost search. It matters because newer Claude models follow legacy scaffolding, the instructions left over from an older model and prompt, more literally than older models did. A swap judged under such a prompt can rank models wrongly and can even add cost. The audit is cheap and runs once. Do it ahead of any measurement you intend to keep, and every later comparison carries less noise.